**Q: I've always auto-redirected to the login screen when a refresh dies. Our desktop and tablet clients each store their own Sign in with Claude tokens. Any reason to skip the automatic redirect?**

Yes. With per-device token storage, leave it to the user to start the new sign-in after `invalid_grant`. In Sign in with Claude (beta), recovery means signing in again with offline access, which lets your app keep its access, and that sign-in ends the tokens on the user's other devices. If the tablet launches it unprompted and the user completes it, the desktop's tokens end, and its next refresh fails with `invalid_grant` too. Treat the user as signed out on the device that got the error, and show something like a sign-in button that they can press when they choose.